**Q: I'm presenting an Agent Battle session that a colleague deployed. Do I need shell access, and what do I press when?**

You don't: nothing during an Agent Battle event (anthropics/cwc-workshops) requires shell access or a redeploy. Sign in to the web admin panel at `<EVENT_URL>/admin` with `ADMIN_KEY`, the facilitator key, and use these controls:

- **Open window** is pressed at GO, because scores count only while the window is open.
- **Close window** freezes the board for the prize ceremony.
- **Reset board** is used between cohorts or sessions.
- **Download backup** comes before anything risky, and **Restore** is there if needed.
- The **Connected bots** table shows live who is actually up.